**Surely opening a Managed Agents stream replays whatever already happened in the session? I send my message first, then connect.**

It doesn't replay anything. A Claude Managed Agents session event stream (beta) provides real-time updates as the agent works, but it delivers only the events emitted after the stream opens. Sending first creates a race condition: the session may emit events in the gap before you connect, and that stream won't deliver them.

Swap the order. With the Python SDK, enter `client.beta.sessions.events.stream(session.id)` first, and call `client.beta.sessions.events.send(...)` inside that `with` block. For events from before the stream opened, list the history with `client.beta.sessions.events.list(session.id)`.